Retired teacher Margit subscribes to a dozen gardening newsletters that bury her personal mail. She wants them moved out of sight, and she would also like one digest each morning.

Anthropic's email-agent demo handles such jobs with listeners, TypeScript files that run when an event occurs, and its listener-creator skill lists a pattern for each wish.

**Auto-Archive** runs a basic filter, archives the email, marks it as read, and optionally notifies. The matching context methods are:

```typescript
await context.archiveEmail(emailId);
await context.markAsRead(emailId);
```

**Scheduled** runs at a specific time, queries emails, analyzes them, and sends a summary. It needs its cron schedule configured outside the listener file.

Margit's newsletters follow Auto-Archive, where she can skip the notification because it is optional, and her morning digest follows Scheduled.